Claude for Outlook, Anthropic's add-in for Microsoft Outlook, helps users catch up on unread email and draft replies. An update that Anthropic announced on December 16, 2026 added feedback on writing style. A user can tell Claude when a draft doesn't match how they write, for example when it is too formal or too long, and can save that feedback so it carries over to future email drafts.